**I've inherited a PHP project pinned to an Anthropic SDK release older than 0.43.0, and its Claude uploads send `files-api-2025-04-14`. Can I just delete the header?**

Upgrade first. The Claude Files API is out of beta, and the current approach is to call `$client->files` with no beta header, but that requires Anthropic PHP SDK 0.43.0 or later. The `files-api-2025-04-14` header belongs to older code, so moving off it is the right goal. After upgrading, an upload looks like this:

```php
use Anthropic\Core\FileParam;

$file = $client->files->upload(
    file: FileParam::fromResource(fopen('upload_me.txt', 'r'), contentType: 'text/plain'),
);
```

Check any code that reads expiry times. With the header, `expiresAt` comes back only when an expiry was set, and without it, `expiresAt` is `null` for a file with no expiry.